**Creating a Zoom user and then a meeting for that user**

Scheduling a meeting for a newly created Zoom user takes two steps: `createUser`, requiring `user:write:admin`, followed by `createMeeting`, requiring `meeting:write:admin`. The second step needs the new user's ID and gets it by searching earlier results by step name:

```javascript
      const user = previousResults.find(r => r.name === 'createUser').data;
      return await createMeeting(user.id, {
        topic: 'Onboarding Meeting'
      }, token);
```

Both steps share one object shape, made of `name`, `requiredScopes` and an async `execute(token, previousResults)`. Together they form `userMeetingChain`, the chain example in the Zoom plugin's authorization-patterns reference.